**Three places, one story**

At a cybersecurity reseller, what the team knows about rivals is split up. Deal outcomes are in the CRM, research write-ups are in shared documents, and the freshest remarks appear in team chat. Rafael, the sales operations lead, cross-checks them manually and misses connections.

Claude can be connected to all three: the CRM for sales data, Google Drive for competitive research documents, and Slack for team discussions about competitor challenges. Claude finds patterns across the three sources and creates richer battlecards, the per-competitor sheets reps consult on calls, with more context. For example, if the Slack #sales channel mentions DataGuard's implementation delays and the CRM notes confirm it, Claude emphasizes that vulnerability. Rafael connects the CRM, Google Drive and Slack, then asks Claude to build the battlecards using all of them.